**Optional headers when fetching a self-hosted work item**

A request for a single work item in a self-hosted environment can carry a version string, a list of beta values and a workspace ID, and none of the three is marked as required. They travel in `anthropic-version` (string), `anthropic-beta` (array of `AnthropicBeta`) and `anthropic-workspace-id` (string). The Claude API operation that takes them is the beta Get Work Item endpoint, `GET /v1/environments/{environment_id}/work/{work_id}`.